# Choosing a cloud environment for a Claude Code scheduled task

Every run of a cloud scheduled task (formerly a routine, in research preview) happens in a cloud environment. You pick it under **Cloud environment** in the **New scheduled task** dialog, either below **Trigger** or under **Advanced settings > General**. A preselected environment can be kept or swapped. The environment governs three things: how much internet access a run has, which environment variables Claude can use, and a setup script for dependencies and tools.

| The task needs | What to do |
|---|---|
| Only package registries, cloud provider APIs, container registries, or common development domains | Keep **Default**. It has **Limited** network access with **Allow package managers** checked, and these four categories make up its default allowlist. |
| Direct access to your own services, or a domain outside the allowlist | Edit the environment's network access before the task runs. |
| An environment of its own | Create the new environment first, then select it for the task. |
| Tools or dependencies installed | Put them in the setup script. Its result is cached, so it does not run again for every session. |
| Values that others may see | Use environment variables. |
| A key for an API that Claude calls during the run | In an Anthropic-hosted environment, store it as a network secret. |

The last two rows differ because of visibility: an environment variable can be read by anyone who uses that environment, which makes it the wrong home for an API key. Network secrets have a limit of their own, since some requests never get one.

Connectors included in the task sometimes need their hosts allowed in the network settings too.